**Q: When is Zoom's Component View the better pick?**

The zoom-meeting-sdk-web skill in the partner-built Zoom plugin names four situations for Component View, the embeddable option of the Zoom Meeting SDK for Web. The first is when the meeting has to sit in a specific area of your page. The second is when you are building a React, Vue or Angular application. The third is when you want Promise-based async/await syntax, and the fourth is when you need custom positioning and resizing. Component View creates its client with `ZoomMtgEmbedded.createClient()` and can be placed in any container, whereas the other option, Client View, takes over the full page and uses callbacks.